The redirect URI for the console of a self-hosted Claude Managed Agents server is the server's HTTPS address with a trailing slash. Add it in your identity provider as the second redirect URI of the application registered for the terminal login, and allow the matching origin for cross-origin (CORS) requests. With an example host:

- Redirect URI: `https://cma.example.com/`
- Allowed origin: `https://cma.example.com`